Reusing a response `id` from a staging workspace as the `previous_message_id` of a production workspace request will not yield a prompt comparison on the Claude Messages API. The stored fingerprint of the earlier request is scoped to its own organization and workspace, so a request from another one cannot be checked against it. Cache diagnostics answers such a request with the `cache_miss_reason` type `previous_message_not_found`.